**How Claude Code fills in missing plugin dependencies**

When a plugin lacks a dependency, Claude Code has several ways of fetching it, added over two releases. In 2.1.116, background plugin auto-update and the `/reload-plugins` command started installing missing dependencies automatically from marketplaces already added. Release 2.1.117 extended this further: adding a marketplace with `claude plugin marketplace add` resolves missing dependencies from configured marketplaces, and rerunning `plugin install` on an installed plugin installs what is missing rather than halting at "already installed".